**Q: Can I just email our account team that our existing org has no PHI?**

Background: my company has a BAA with Anthropic and also Legacy ZDR. I'd like EFS without adding another organization, and skipping the portal seemed simpler.

**A:** Don't send that email. When a company has both a Business Associate Agreement (BAA) with Anthropic and Legacy Zero Data Retention (ZDR), it should not confirm that its current organization is free of protected health information (PHI). That holds for both channels: the Verification Portal (https://portal.anthropic.com) and your account team.

The path for this combination is to use Enterprise Frontier Safeguards (EFS), which is in beta, in a new organization.